**`--ip-address-type ipv4` on the Claude apps gateway load balancer**

`--ip-address-type ipv4` keeps the internal Application Load Balancer (ALB) in front of Claude apps gateway from being dual-stack. The flag matters because an internal dual-stack ALB publishes public-range AAAA records, and the `/login` private-network check rejects them. The worked AWS example for this Claude Code gateway on ECS Fargate combines it with `--scheme internal` and `--type application`:

```bash
ALB_ARN="$(aws elbv2 create-load-balancer --name claude-gateway \
  --scheme internal --type application --ip-address-type ipv4 \
  --subnets $PRIVATE_SUBNETS --security-groups "$ALB_SG" \
  --query 'LoadBalancers[0].LoadBalancerArn' --output text)"
```

`$PRIVATE_SUBNETS` holds the private subnets, and `$ALB_SG` holds the ALB's security group.